A revenue drop of more than 5% from the same period last year earns a red status by default, while growth of 10% or more is needed for green, and anything from down 5% to up 10% is yellow. The comparison with the prior period uses different limits: flat or growing counts as green, a fall of 0% to 10% as yellow, and a fall beyond 10% as red. Both scales are the adjustable channel trend defaults of growth-pulse, a skill in Anthropic's small-business plugin.